`forward_user_identity` upstreams in the Claude Code gateway changed how they handle a 429 response in version 2.1.267. When the developer's email was forwarded to such an upstream and it answers with a 429, the gateway returns that 429 to the developer as-is. It no longer fails over to the next upstream in that case. The reason for the change is to make the proxy's per-user limits hold.